**Choosing a different model for one Claude Code session**

Suppose the `model` setting or the `ANTHROPIC_MODEL` environment variable already selects a model for Claude Code, but one session should run on another. Neither needs editing, because a launch flag overrides both of them for the current session. That flag is `--model`.

```bash
claude --model opus
claude --model claude-sonnet-5
```

The first command uses an alias, and `sonnet`, `haiku`, and `fable` are other examples of aliases. The second spells out a full model name, which Claude Code accepts in the same position.